For the Claude Code `InstructionsLoaded` hook event, which fires when an instruction file such as `CLAUDE.md` loads into context, the matcher is compared with `load_reason`, the input field that says why the file loaded. This matcher fires for files loaded at session start:

```json
"matcher": "session_start"
```

This one fires only for lazy loads, which happen later in the session:

```json
"matcher": "path_glob_match|nested_traversal"
```